A systems administrator maintains a shell script that lists roles and spending caps, pulls IDs out of the results with text filters, and pastes them into the next command. He also wants to avoid depending on beta methods.

Version 2.5.0 of the Anthropic CLI (`ant`), released 2026-11-02, addressed both points. It added generally available (GA) methods for analytics, spend limits and RBAC (role-based access control). It also let the CLI fill RBAC and spend limit request IDs from piped output, so one command's output can supply the IDs for the next request.

With 2.5.0 or later, he can move the script to the GA methods and use pipes for those IDs. The ID filling in that release named RBAC and spend limit requests, and analytics was not listed for it.